The tool use decision belongs to Claude in an application that combines Claude with the Model Context Protocol (MCP). Given the user's query and the available tools, Claude decides that a tool is needed and specifies which one. The application's server then asks its MCP client to run that tool, and the client sends a CallToolRequest, the message that requests tool execution, to the MCP server.